**From audit results to the next step**

A web agency's tool audits client sites for broken links using many agents. The developer planned a separate service to collect the results, write a summary, and launch a follow-up job that drafts fixes.

With workflow runs in Claude Managed Agents (beta, header `managed-agents-2026-04-01`), the session's own agent can do that. A run is the execution of a program that the agent wrote to coordinate other agents. When the run ends, the agent that the session runs gets a turn to read what the run did. It can then answer you with the summary or start another run to draft the fixes. In some cases that turn comes later or doesn't come, so the tool should not assume an immediate reply, and it can watch for `workflow_run.status_ended` on the session's event stream.